An internal admin panel at a furniture retailer lists the vaults that hold its agents' credentials. It updates each row with whatever notification came last. One vault that was archived and then removed keeps appearing as "archived", although it no longer exists.

Claude Managed Agents webhooks carry no ordering guarantee. A `.deleted` event can arrive before the `.archived` event for the same resource, which is what happened with `vault.deleted` and `vault.archived` here. Sessions are affected too: `session.status_idled` may arrive before `session.outcome_evaluation_ended`.

The panel should drive its state from the resource it fetches, not from arrival order. Each delivery becomes a prompt to look up the current state, for example `client.beta.sessions.retrieve(data.session_id)` for a session in the Python SDK. Deletion events are the exception to fetching: no object is left, so the handler treats the event itself as final and ignores a late `vault.archived`.